**Chart dollars and billed dollars**

A finance-minded founder of a podcast show-notes tool is reconciling her Claude API spending. She has been reading a chart in Anthropic's cost and intelligence guide as though it showed what Anthropic was billed for the experiment, and she plans to set it beside her monthly statement.

The axis label tells her what kind of number she has. Charts labeled "notional USD" do not report invoices. They take each request's token counts, the measured input and output, and price them at the stated rates. For Claude Sonnet 5, those rates are $2 USD per million input tokens and $10 USD per million output tokens.

For a like-for-like comparison, she can repeat that calculation: collect the token counts of her own show-notes requests and multiply them by the same rates. Her report should describe the chart's values as computed costs.